`x-should-retry: true` is the header on the `503` that the Claude Enterprise Plugins API can return when several installation-setting writes for the same plugin arrive at the same time. The server works through such writes one after another and can answer some with `503` without applying them. Repeating the write is safe: wait a second or two, then send it again. Sending a plugin's writes to `/v1/organizations/plugins/{plugin_id}/installation_settings/{target}` one at a time is the recommended pattern.